**Where pipeline and customer numbers come from**

Multiplying each deal's value by its stage probability gives the weighted pipeline. Grouping deals by owner shows deal owner performance, while close dates and outcomes on deals yield win rate and cycle time. A CRM deals search counts deals per stage, and the create date and source property on contacts reveal new contacts and lead sources. In the report-builder skill of Anthropic's small-business plugin, all of these metric families are mapped to HubSpot.